**Where on my page should the Claude login button go?**

*So I've got a login screen with an email form and a couple of other providers already. I was thinking of tucking the Claude option away on a separate screen to keep things tidy. Is there any guidance on placement?*

Yes, and it points the other way. With Claude Platform OAuth (beta), the sign-in button belongs next to your application's other sign-in options. In your case, that means the login screen where the email form and the existing providers already sit. Put the `<a class="claude-button" href="/auth/claude">` element from Anthropic's sample alongside them, give it an allowed phrase such as "Sign in with Claude" or "Continue with Claude", and point its `href` at your back-end route that starts the sign-in.